**When is it safe to switch reasoning modes in a Claude agent?**

The safe moment is after Claude has given its full response and before the next turn starts. An agent that switches earlier, say on the request that returns a tool result, gets no warning from the Claude API. That request runs without thinking, its cached messages miss, and thinking blocks that would leave the turn invalid can be removed. Since no error signals any of this, inspecting the response for `thinking` blocks is how to learn whether reasoning took place. The rule behind it: a turn, tool loop included, uses a single value of the `thinking` setting.